A bike shop owner keeps his accounts in Xero and worries that a reporting assistant will assume he uses some other accounting program.

In Anthropic's small-business plugin, the report-builder skill treats the accounting ledger as the spine of most small-business reports, because most of those reports resolve to the ledger. Whichever ledger is connected becomes the source: MYOB, NetSuite, QuickBooks, Xero or Zoho Books. The skill treats these five as peers.

Its data sources reference writes the metric families against QuickBooks report names, and separate parts of the file say where each family comes from in NetSuite, Xero, MYOB and Zoho Books. For the bike shop, the ledger figures therefore come from Xero. Amounts in the report carry the business's currency code.